A chess-coaching site runs one agent for openings and another for endgames. Coaches want to step forward and backward through the endgame reviews only, and a nightly task wants to walk through all of them.

The Python SDK for Claude Managed Agents (beta) lists one agent's sessions with `agent_id`. The returned page has `.data`, `.next_page` and `.prev_page`:

```python
first_page = client.beta.sessions.list(limit=1, agent_id=agent.id)
second_page = client.beta.sessions.list(
    limit=1, agent_id=agent.id, page=first_page.next_page
)
previous_page = client.beta.sessions.list(
    limit=1, agent_id=agent.id, page=second_page.prev_page
)
for listed_session in previous_page.data:
    print(f"{listed_session.id}: {listed_session.status}")
```

`prev_page` is `None` on the first page and `next_page` is `None` on the last. The nightly task only moves forward, so it can iterate the page object directly. Reusing a cursor with a different `order` returns a 400 error.